**How can the executor use earlier advice if all I hold is ciphertext?**

*Curious about the mechanics. My `claude-sonnet-5` executor consulted `claude-opus-5-6`, and the result is an unreadable string. Is there a key I'm supposed to manage?*

The server does the decrypting, not your code. With `claude-opus-5-6` as the advisor in Claude's advisor tool (beta, Messages API), the result block's `content` has type `advisor_redacted_result`, with the advice in `encrypted_content`. Include that block unchanged in the message history of your next request. The server decrypts it and renders the advice into the executor's prompt, which is how the guidance carries into later turns.

The procedure is identical for every advisor model. A plaintext advisor such as `claude-opus-4-8` returns `advisor_result` instead, and you send that block back verbatim in just the same way.